Structured outputs, the feature that makes Claude's response follow a JSON schema sent with the request, has stable status on these platforms:

- Claude API
- Amazon Bedrock
- Amazon Bedrock (bedrock-runtime)
- Claude Platform on AWS
- Claude Models on Google Cloud (Anthropic managed)
- Claude Models on Google Cloud (Google managed)
- Microsoft Foundry

The feature also requires a supported model, such as `claude-opus-5-6`.